Ben, a site coordinator at a construction firm, mentions `@Claude` in two Slack channels. In the one with a guest electrician, he gets a short note instead of an answer. In the one shared with a supplier's company, he gets nothing and assumes something broke.

Both outcomes match **Restrict**, the default value of Claude Tag's **How should Claude work in channels with guests** setting. Under it, Claude doesn't reply in a channel that includes a guest. When mentioned, it posts a short notice that it doesn't respond in channels that include guests, with a link to the setting. In Slack Connect channels, those shared with another company, **Restrict** posts no notice.

To get replies, Ben asks an Owner or a Claude Tag admin to choose **Channel only** on each channel page's **Advanced** tab. Only an Owner can choose **Full access**.